**Do I need `default_config` just to remove repo deletion from my agent?** *Every other GitHub tool is fine to keep.*

You don't. All tools of a Model Context Protocol (MCP) server are enabled by default in Claude Managed Agents (beta), so omit `default_config` from the `mcp_toolset` entry and disable that single tool in `configs`:

```json
{
  "type": "mcp_toolset",
  "mcp_server_name": "github",
  "configs": [{ "name": "delete_repository", "enabled": false }]
}
```

The server's remaining tools stay enabled, and you can add further entries with `enabled: false` to block more. If you would prefer that tools added by the server operator stay off until you review them, set `default_config.enabled` to `false` and enable tools explicitly.